**Cheat sheet: which MCP call feeds which Claude call?**

*I keep mixing these up in the Anthropic TypeScript SDK. My Model Context Protocol (MCP) client fetches prompts, tools and resources. What goes where?*

Each MCP client method pairs with a converter from `@anthropic-ai/sdk/helpers/beta/mcp` and a destination:

| MCP client call | Helper | Destination |
|---|---|---|
| `getPrompt()` | `mcpMessages()` | `messages` in `anthropic.beta.messages.create()` |
| `listTools()` | `mcpTools()` | `tools` in `anthropic.beta.messages.toolRunner()` |
| `readResource()` | `mcpResourceToContent()` | a message's `content` array |
| `readResource()` | `mcpResourceToFile()` | `file` in `anthropic.files.upload()` |

Resources are the one case with two options: message content or a file upload. `mcpTools()` takes two arguments, the tool list and the MCP client. `mcpMessages()` and `mcpResourceToContent()` throw `UnsupportedMCPValueError` for values the Claude API doesn't support.